**Do Claude Code mods draw in VS Code, or only in the terminal?**

*I thought mod interfaces were terminal-only. A teammate sees my pane in VS Code, but I'm on Amazon Bedrock and see nothing.*

Mods do draw in the Claude Code VS Code extension, inside the chat panel, starting with extension version 2.1.299. Your setup has a higher minimum. A session that doesn't fetch feature flags, and one on Amazon Bedrock is an example, needs version 2.1.304 or later, so check which extension version you have.

Inside a `ui.render` hook, `e.surface` says which app is drawing, and its value for the panel is `vscode`:

```javascript
on('ui.render', { component: 'AbovePrompt' }, async ($, e, next) => {
  if (e.surface !== 'vscode') return next(e)
  const { Text } = $.ui.resolve(e)
  return Text({ children: ['Drawn in the panel'] })
})
```